Dmitri's Python script talks to the Claude API without trouble whenever he supplies role instructions. On the runs where he has none, his variable defaults to `None`, he forwards it anyway as `system=system`, and the request isn't accepted.

The cause lies in how the `system` parameter works. It carries the system prompt, a plain string that guides how Claude responds, and the Claude API does not accept `system=None`. Code that calls `client.messages.create` has to include `system` only when a system prompt is actually provided and leave it out otherwise.

Building the arguments in a dictionary makes that easy:

```python
params = {
    "model": model,
    "max_tokens": 1000,
    "messages": messages,
}

if system:
    params["system"] = system

message = client.messages.create(**params)
```

When Dmitri's `system` variable is `None`, the key never enters `params`, so the request goes out without it.